Someone who belongs to several organizations selects one of them, and after that a workspace, during their first CLI sign-in to Claude Platform. A member of just one organization needs to select only the workspace. Sign-in happens through the browser, which opens by itself once the developer runs this command of the `ant` CLI, the tool recommended for local work with Claude Managed Agents (beta):

```bash
ant auth login
```